Inside an open-source note-taking plugin sits a hand-typed table of each model's context size and output ceiling. The plugin uses it to warn people before they send too much text, and a volunteer has to update it whenever a model such as Claude Haiku 5.5 arrives.

The Models API removes that chore. It lets a developer query a model's limits and capabilities programmatically, so the plugin can look up `claude-haiku-5-5` in code and stop depending on someone copying numbers by hand.

As a check on the results, the published limits for Claude Haiku 5.5 are a 1M token context window and 128K tokens of maximum output on the synchronous Messages API. The model accepts text and images as input and produces text.